# Choosing modules in the Corporate Counsel Plugin

Anthropic's claude-for-legal repository includes the Corporate Counsel Plugin (`corporate-legal`), whose in-house workflows are split into four modules: M&A, Board & Secretary, Public Company, and Entity Management. Each user switches on only those that fit the job. The plugin's README pairs roles with modules as follows.

- **If you are in-house M&A counsel,** activate M&A.
- **If you are a corporate or assistant secretary,** activate Board & Secretary.
- **If you are the general counsel (GC) of a public company,** activate M&A, Public Company, and Board & Secretary.
- **If you are the GC of a private company,** activate M&A, Board & Secretary, and Entity Management.
- **If you work in legal ops or are a solo GC,** mix and match whichever modules apply.

The two GC profiles differ in one module: Public Company for the first, Entity Management for the second. A public-company GC should know that the README shows no skills for Public Company yet and states that they are coming in the next release.

Board & Secretary appears in three of the fixed pairings and holds two skills. The board-minutes skill detects meetings from the calendar and turns them into draft minutes in the house format. The written-consent skill, invoked as `/corporate-legal:written-consent`, searches a consents repository for precedent and drafts a precedent-matched unanimous written consent. It supplies a signatory tracker and gives a scope warning for major one-off actions.